**Q: Which platforms does the Zoom plugin's Meeting SDK skill cover?**

The `build-zoom-meeting-sdk-app` skill in the partner-built Zoom plugin points to platform guides for nine targets of the Zoom Meeting SDK: Android, iOS, macOS, Unreal Engine, Linux, React Native, Electron, Windows and Web. The Web guide, `web/references/web.md`, handles both Component View (the meeting embedded in a div) and Client View (Zoom's full-page UI). The other eight each have their own skill file, such as `android/SKILL.md`, `linux/SKILL.md` or `windows/SKILL.md`. Android, iOS, macOS and Unreal also have short pointer docs under `references/` for fast routing from broad Meeting SDK questions.